To keep unsigned extensions from being installed in Claude Desktop on a given computer, or to switch off extensions or the extension directory on that machine, an organization turns to its IT administrator. The allowlist of approved desktop extensions shouldn't be relied on alone to control what runs on a computer, so turning extensions off there calls for a computer-level setting. These settings, available alongside the other extension controls for Team and Enterprise organizations, are called device keys.